**The `thinking` field when Claude Opus 4.8 receives your retry**

The `thinking` field must be present for Claude Opus 4.8 to think: without it, the model runs with no thinking. For your own fallback retry after a refusal, the setting that keeps thinking is:

```json
{"thinking": {"type": "adaptive"}}
```

Timing matters if the retry redeems fallback credit with a credit token. Send this value on the first request as well, because introducing it only on the retry fails the token's match.